Forty-nine is the maximum number of users whose gallery-view position a Windows Zoom Meeting SDK app can set, according to the Zoom plugin's advanced video guide in anthropics/knowledge-work-plugins. Duplicate positions are resolved in favor of the final call: if two users both receive slot 2, the earlier assignment is dropped and the later one takes effect. Both rules govern the Windows-only gallery ordering helper, `ISetVideoOrderHelper`.

```cpp
// orderHelper is an ISetVideoOrderHelper*
orderHelper->AddVideoToOrder(presenter1Id, 2);
orderHelper->AddVideoToOrder(presenter2Id, 2);  // only this last one applies
```